Cox Automotive's data teams changed how they worked over the decade leading up to Anthropic's case study of the company. They began as siloed operations whose primary focus was vehicle valuations. They moved to building a data platform that is centralized and governed, and that platform powers AI applications across all of Cox Automotive's solutions.